**Q: Hoping to let Claude prune search results with code before reading them. We're on the Google-managed Claude offering in Google Cloud. Possible?**

Not on that platform. The feature you're describing is dynamic filtering, which comes with `web_search_20260209` and later versions of Claude's web search tool. Claude Models on Google Cloud (Google managed) supports only the basic version, `web_search_20250305`, which has no dynamic filtering.

Web search itself does work there: it's available in the Messages API on all models, so add the basic `web_search` tool to your request's `tools`. Claude Models on Google Cloud (Anthropic managed) is a separate offering that doesn't carry this limit. Dynamic filtering also depends on the model, being available with Claude 4.6 and later models and Claude Mythos Preview.